Before building any automation, a consultant named Bridget wants one terminal command showing that she can read a client's list of token issuers. She has a sample command, but its variable name makes her think that an API key belongs there.

The Claude API's example call for List Federation Issuers is:

```bash
curl https://api.anthropic.com/v1/organizations/federation_issuers \
    -H 'anthropic-version: 2026-10-21' \
    -H "Authorization: Bearer $ANTHROPIC_API_KEY"
```

Despite the name `$ANTHROPIC_API_KEY`, the bearer token has to be an OAuth access token with the `org:admin` scope. An Admin API key is not accepted by this endpoint. Bridget can obtain the right token from `ant auth login --scope org:admin` or from a workload identity federation rule. The `anthropic-version` header is optional, and the example sets it to `2026-10-21`.